Hannah, a data engineer, asked Claude Code to rename a column across her SQL scripts. Claude did it with a single shell command. She disliked the result and ran `/rewind`, but the scripts still carry the new name.

This is expected. Claude Code's checkpoints, the restore points that `/rewind` uses, track files that Claude changed with its file editing tools. A file that only Bash commands changed was never tracked, so rewinding leaves it exactly as it is. Claude had not edited Hannah's scripts with those tools at any time in the conversation, which put them outside the checkpoints.

The way to revert such a file is version control, such as Git. Hannah restores the scripts from her last commit and then tells Claude how she wants the rename done.